**Q: I've shipped plenty of backends. Is there a practical payoff to learning how a Claude request moves through the Anthropic API, or is it just background theory?**

The payoff is practical. The request lifecycle is the path from your app to your server, on to the Anthropic API, through model processing, and back again. Knowing it helps in four ways. You can design architectures that protect your API keys by keeping them on your server. You can set token limits that suit your use case. Your application logic can handle the different stop reasons, which say why generation ended. Debugging also gets easier, because you understand where in the pipeline an issue might occur. Familiarity with the terminology and overall process is enough, without memorizing every detail.